**What `pause_turn` never means**

`pause_turn` never signals that the Claude Messages API is waiting for the developer's code to run a tool. It reports only that the server-side loop for server tools, such as web search, reached its iteration limit. Whenever Claude stops to call a client tool, meaning a tool that the application runs itself, the response's `stop_reason` is `tool_use`. Logic for running client tools therefore belongs in the `tool_use` branch of a handler.